Moving a tunnel token and a hand-made certificate into the cluster is part of installing an MCP tunnel (research preview, Claude Platform) without programmatic access. Ensure the namespace with `kubectl create namespace mcp-tunnel --dry-run=client -o yaml | kubectl apply -f -`, a no-op when it exists. The certificate files go in from disk and the token goes in as a literal:

```bash
kubectl -n mcp-tunnel create secret generic mcp-tunnel-cert \
  --from-file=tls.crt=data/tls.crt --from-file=tls.key=data/tls.key
kubectl -n mcp-tunnel create secret generic mcp-tunnel-token \
  --from-literal=tunnel-token='eyJ...'
```

The results are the Secrets `mcp-tunnel-cert` and `mcp-tunnel-token`.